The knowledge skill is one half of the pairwise skills Anthropic's data team recommends for analytics agents; the runbook skill is the other. A skill is a folder of markdown the agent reads on demand. The knowledge skill is a thin top-level router: it tells the agent to try the semantic layer first and, where there is no coverage, points to ~30 domain reference files on tables, columns, joins and gotchas. The team's June 3, 2026 article calls it the answer to retrieval failure, narrowing a million-field warehouse to a few dozen curated files before a query is written.